**The stack of the app that the demo agent produces**

A single-table Amazon DynamoDB database, a backend of AWS Lambda on Node.js 20 with API Gateway HTTP API, and a frontend made with React 18/19, Vite 6/7, Tailwind CSS v4 and React Router v7 make up the serverless monorepo app that an autonomous agent generates in anthropics/riv2025-long-horizon-coding-agent-demo. That generated project is called Canopy, and its stack is listed separately from the harness that runs the agent.